**Q: Half the Zoom CoBrowse documentation links I've dug up lead to 404 pages. It's getting pretty frustrating! I have the Zoom plugin for Claude installed, so is there somewhere steadier to look, especially for code that actually runs?**

There is. When official Zoom CoBrowse SDK doc links are stale or return 404, the troubleshooting guide in the Zoom plugin's cobrowse-sdk skill says to prefer the curated references under `references/`. Those references are meant to stay stable even if external URLs drift. For working code, the guide's advice is to start from the official sample repos that the skill references and then adapt them to your own stack.